A regional sales head wants to ask questions of company data without waiting on an analyst. Her worry is getting an answer that ignores how her company defines its own terms, or one that nobody can check afterward.

ThoughtSpot's agentic analytics platform is aimed at business users like her. As Anthropic described it on September 23, 2026, the platform delivers decision-ready insights grounded in the company's semantic and context layer, meaning its own business definitions and context. It gives trusted answers through deterministic and verifiable queries. The grounding speaks to her concern about definitions, and the verifiable queries speak to her concern about checking results. If she asks which model is underneath, Francois Lopitaux, SVP Product Management at ThoughtSpot, has stated it: "Our Agentic Analytics platform runs on Claude."